**Worked example: Claude Desktop signed in through a Claude apps gateway**

An administrator runs a Claude apps gateway whose `listen.public_url` is `https://claude-gateway.internal.example.com`. Developer devices already have `"allowedProviders": ["gateway"]` in Claude Code's `managed-settings.json` (Claude Code v2.1.285 or later), so Claude Code sessions off the gateway are refused. The next task is to add Claude Desktop.

Connecting Desktop takes one setting on each side. In Claude Desktop's own managed configuration, `bootstrapUrl` is the public URL followed by `/user/bootstrap`:

```
https://claude-gateway.internal.example.com/user/bootstrap
```

On the gateway, a `desktop` key in a user's policy opts that user in.

Because `allowedProviders` is set, Desktop's Cowork and Code tab sessions now have to match the list. The administrator finds two kinds of users.

The first group's gateway policy delivers settings under the `code` key. Their Cowork and Code tab sessions count as `"gateway"` already, so their file stays as it is.

The second group's policy delivers no settings under `code`. These users need `"customEndpoint"` in the list, plus the gateway's URL pinned as `ANTHROPIC_BASE_URL` in the `env` block:

```json
{
  "forceLoginMethod": "gateway",
  "forceLoginGatewayUrl": "https://claude-gateway.internal.example.com",
  "parentSettingsBehavior": "merge",
  "allowedProviders": ["gateway", "customEndpoint"],
  "env": {
    "ANTHROPIC_BASE_URL": "https://claude-gateway.internal.example.com"
  }
}
```

This file goes to developer devices only. The gateway host must not carry `allowedProviders`, since `claude gateway` refuses to run with that key.